**I'm new to Zoom development and I'm filling in my `.env` file. There's a key called `ZOOM_WEBHOOK_SECRET` and I have no idea what to paste there. Where does that value come from?**

It comes from Zoom Marketplace. According to the webhooks environment-variable reference in the Zoom plugin for Claude (a partner-built plugin in the anthropics/knowledge-work-plugins repository), the path is Zoom Marketplace -> Event Subscriptions -> Secret Token. The Secret Token shown there is the value you assign to `ZOOM_WEBHOOK_SECRET`, which the reference marks as required and which is used for HMAC signature verification of webhook payloads. Once you have copied it, the same reference says to keep the webhook secret in server-side secret storage only.